The setup script for a language-tutoring app creates an agent and stores its ID for later steps. Those steps fail because the stored value has quotation marks around it, and the developer has been stripping them with `sed`.

Anthropic's `ant` CLI, the shell interface to the Claude API, handles this with two flags used together. `--transform` takes a GJSON path that picks a field out of the response, here `id`. The `-r` flag, long form `--raw-output`, prints a string result without quotes, following `jq` semantics.

```sh
AGENT_ID=$(ant beta:agents create --name "My Agent" --model '{id: claude-sonnet-5-6}' \
  --transform id -r)
```

`AGENT_ID` now holds the bare ID, and the `sed` step can go. The command creates a Claude Managed Agents agent, a beta resource, so it lives under `beta:` and the CLI adds the beta header.